After half an hour in editor autocomplete, the developer of a fitness-coaching app still can't find where the Anthropic SDK accepts the app's client ID for looking up whether a gym is linked.

The search comes up empty because the SDK doesn't send `oauth_app_id`, the query parameter that carries the client ID. In the Claude Platform OAuth beta, checking a linked customer's status through `GET /v1/user_profiles/{id}` therefore means calling the endpoint directly over HTTP. With cURL, and the operator service account's access token in `ANTHROPIC_AUTH_TOKEN`, it looks like this:

```bash
curl "https://api.anthropic.com/v1/user_profiles/uprof_01HV9Z?oauth_app_id=clid_01ABcDeFgHiJkLmNoPqRsTuV" \
  -H "authorization: Bearer $ANTHROPIC_AUTH_TOKEN" \
  -H "anthropic-version: 2026-10-21" \
  -H "anthropic-beta: user-profiles-search-2026-08-30"
```

The `uprof_…` value is the gym's user profile ID, and the `clid_…` value is the app's client ID.